Noibu's plugin for Claude reaches beyond a store's session, error, and conversion data. It also connects Claude to marketing, support, and commerce platforms, which its Claude marketplace listing describes as the platforms "that put insight into motion." The listing says that by linking Claude to both the store data and these platforms, the plugin "bridges the gap between customer experience and revenue."